An electronics shop's developer, Priya, sends Claude the same instructions and full returns policy ahead of each shopper's question. She wants those repeated instructions to be quicker and cheaper to process.

Prompt caching in the Claude API can cache the system prompt, which holds the instructions sent before the messages. In the Claude Python SDK, she writes `system` as a list of text blocks and adds `cache_control` to the last block to cache. Here `POLICY` holds the returns policy:

```python
response = client.messages.create(
    model="claude-opus-5-5",
    max_tokens=4096,
    system=[
        {"type": "text", "text": "You answer questions about returns."},
        {
            "type": "text",
            "text": POLICY,
            "cache_control": {"type": "ephemeral"},
        },
    ],
    messages=[
        {"role": "user", "content": "Can I return opened headphones?"}
    ],
)
print(response.usage)
```

Both system blocks are cached, since the API caches everything through the marked block. The question differs each time, so it goes in `messages`, after the marker. On Claude Opus 5.5, the cached text must be at least 512 tokens.